**Shutting off every plugin marketplace**

While his team reviews which plugin catalogs to adopt, Kenji, an IT manager at a manufacturer, wants Claude Code to accept none at all. The managed setting `strictKnownMarketplaces` is an allowlist of marketplace sources, and an empty list blocks every source, the official marketplace included:

```json
{ "strictKnownMarketplaces": [] }
```

The key can also be spelled `allowedMarketplaces` on Claude Code v2.1.232 or later; older clients ignore that alias.

Kenji should know three limits. Listing a source later won't register that marketplace, which is the job of `extraKnownMarketplaces`. The allowlist can't restrict individual entries inside a marketplace it allows. It also doesn't block `--plugin-dir`, which the `disableSideloadFlags` managed setting rejects.